A desktop engineer at a transit agency has six laptop models and wants to know which of them will cope with Claude's agentic work before he pushes any package. His plan was to install Claude Desktop on one of each, sign in with a test account, and see what breaks.

The Cowork readiness check saves him that effort. Cowork is the agentic workspace in Claude Desktop, and on Windows it needs a virtual machine that each device must be able to start. The check verifies most of those virtualization requirements on a device with no installation and no sign-in.

He should launch it as an administrator, because only then can it read the service logon right. Since the check covers most of the requirements rather than all of them, he still walks through the remaining items for his Claude for Government rollout himself.